A grant-writing tool generates a PDF of each draft and, since Claude "wrote" it, files that PDF under Claude's side of the chat history. On Claude API version `2026-10-21`, the follow-up request fails with a 400 error.

The Messages API in this version rejects a `document` block that sits directly in an `assistant` message. Documents belong in `user` messages, so the tool should attach the draft to the writer's next turn, alongside a request such as "tighten the budget paragraph."

One case needs no cleanup. When a document is nested inside another block, for example a web fetch tool result that Claude returned after reading a funder's guidelines, it is still accepted when the history is sent back. Only `document` blocks at the top level of an `assistant` message's content have to move.